**Someone on my team mentioned loading a "mod" in Code. We set sandbox limits in Claude Desktop on 3P, so those cover mods too, don't they?**

Mods aren't inside the sandbox. In Code, the embedded Claude Code interface of Claude Desktop on third-party (3P), users can load their own mods, and a mod is code that runs outside the sandbox. The sandbox is how your folder and network limits reach shell commands, so don't treat it as containment for mods. Hooks and local MCP servers run outside it as well. As an administrator you can stop user-installed mods from loading, and it's worth reviewing what a mod can do without approval before you decide whether to let them run.